`associatedData`, found in AWS CloudTrail at `requestParameters.encryptionContext.associatedData`, is only one part of a filter for the expected access-denied errors that Anthropic's customer-managed encryption key (CMEK) checks produce on Claude Platform and Claude Enterprise. Any caller can set it, so the filter must match all three of these values:

* `requestParameters.encryptionContext.associatedData`: `Y21lay12YWxpZGF0aW9u`
* `userIdentity.accountId`: `915198916910`
* `resources.ARN`: `arn:aws:kms:<REGION>:<AWS_ACCOUNT_ID>:key/<KEY_ID>`